**Why an organization can disappear from a Claude Mobile app**

An organization may vanish from a newer Claude Mobile app version, with its saved copy and unsent drafts later removed from the phone, while the user's account loses nothing. An offline phone holds on to its copy. Older app versions leave saved data in place and may display only a generic error, though they are blocked as well. This behavior comes from a block under Mobile app restriction, a Team and Enterprise setting.